**Last time I ran out of usage, I had to come back and restart the task by hand. Can Claude Code pick it up by itself after the reset?**

Yes, under two conditions: the session is interactive, and you're signed in with a claude.ai subscription. In that case Claude Code can wait in the open session after you hit a usage limit and then continue the interrupted task shortly after the limit resets. You can start or cancel a wait, and you can turn automatic continue off if you prefer to resume the work yourself.

Your earlier experience may come from an older release. Before v2.1.234, Claude Code didn't offer this wait.